Rejected settings do not always come from the application's own code. When requests travel through an intermediary that adjusts them by model ID, a release unaware of the new model might add settings that Claude Opus 5.6 refuses, or it might turn away the ID itself. The check to run is whether that framework or gateway release recognizes `claude-opus-5-6`.